**Exercise: a per-developer Write acceptance rate in Python**

*Task.* Given a list of records from the Claude Code Analytics API, report how often each developer accepted proposals from one Claude Code tool. The result feeds a spreadsheet that compares Claude Code with Cursor and Copilot, a use that exported metrics support.

*Step 1: name the actor.* Records identify people in two ways. A `user_actor` has `email_address` and covers OAuth authentication, the most common case. An `api_actor` has `api_key_name` and covers API key authentication.

*Step 2: sum first, divide last.* The acceptance rate is defined per tool type as `accepted / (accepted + rejected)`. One actor can have several records in a day, so the counts are added before the division.

```python
from collections import defaultdict

def acceptance_rates(records, tool):
    totals = defaultdict(lambda: [0, 0])
    for r in records:
        actor = r["actor"]
        if actor["type"] == "user_actor":
            name = actor["email_address"]
        else:
            name = actor["api_key_name"]
        counts = r["tool_actions"][tool]
        totals[name][0] += counts["accepted"]
        totals[name][1] += counts["rejected"]
    return {n: a / (a + j) for n, (a, j) in totals.items() if a + j}
```

*Step 3: check by hand.* With `tool="write_tool"` and one record of 8 accepted and 1 rejected, the rate is 8 / 9, about 89 percent. With `tool="edit_tool"` and counts of 45 and 5, it is 45 / 50, or 90 percent.

*Extension.* Run the function on records from several months ago to get a baseline. Those days can still be requested, because historical analytics data is kept and no deletion period is specified.